Daniel's onboarding agent needs a human decision partway through a run, and the human is in a browser tab. His first attempt stopped the agent, saved the question, and started over with the reply pasted into a new prompt.

The Claude Agent SDK lets the run wait instead. Anthropic's TypeScript AskUserQuestion HTML previews demo does this inside `canUseTool`, the server-side callback that fires when Claude calls the `AskUserQuestion` tool. The server forwards the question to the browser over WebSocket, puts a promise resolver in a `Map`, and awaits the promise.

Once the browser's answer comes in, the server resolves that promise and the callback returns:

```ts
{ behavior: "allow", updatedInput: { questions, answers } }
```

The user's choice travels in `updatedInput.answers`, and the SDK carries on from where it paused.